**Client secret or signed JWT: picking an OAuth type in Claude Tag**

An admin holding a client ID and secret for machine-to-machine OAuth connects the API to Claude Tag with a custom connector whose credential type is **OAuth 2.0 client credentials**. Other APIs, DocuSign among them, hand out an access token in return for a JWT that is signed with your private key. For those, the matching choice in the **Credential type** field is **OAuth 2.0 JWT bearer**.